`GCP_WORKLOAD_IDENTITY_PROVIDER`, `GCP_SERVICE_ACCOUNT` and `GCP_PROJECT_ID` are GitLab CI/CD variables for running Claude Code GitLab CI/CD (beta) on Google Cloud's Agent Platform. `GCP_SERVICE_ACCOUNT` is the service account email, and `GCP_PROJECT_ID` is the Google Cloud project ID. `GCP_WORKLOAD_IDENTITY_PROVIDER` is the provider resource name, written without the `//iam.googleapis.com/` prefix:

```text
projects/123456789/locations/global/workloadIdentityPools/my-pool/providers/my-provider
```

The example Agent Platform job also requires `CLOUD_ML_REGION`, the Agent Platform region (for example, `us-east5`).